A pending bank dispute of a Claude payment prevents Claude's Support team from processing a refund, because the disputed funds are pulled back immediately. The user has two choices. One is to keep working with the bank until the dispute is resolved. The other is to withdraw the bank dispute, which allows Anthropic to process a refund.